A technical writer named Tomasz has installed the example-plugin from Anthropic's anthropics/claude-plugins-official repository and wonders what he should type for Claude Code to draw on its reference template. The answer is in the frontmatter of example-skill, whose `description` field sets out when the skill should be used:

```yaml
description: This skill should be used when the user asks to "demonstrate skills", "show skill format", "create a skill template", or discusses skill development patterns. Provides a reference template for creating Claude Code plugin skills.
```

So a request such as "show skill format" matches one of the listed phrases, and a conversation about skill development patterns fits as well. The body of example-skill adds that it applies to requests about creating or understanding plugin skills and to skill template or reference needs.